**Zoom plugin guidance on failed initialization**

The Zoom plugin for Claude, a partner-built plugin in the anthropics/knowledge-work-plugins repository, attaches a failure rule to its React Native Meeting SDK lifecycle: "If initialization/auth fails, stop and rotate token before retrying." The rule covers both initialization failures and authentication failures. In that lifecycle, initialization is done by `initSDK`, which runs once with `jwtToken`, `domain` and logging options.